**The `--bare` flag in Claude Code 2.1.286**

`--bare` is a Claude Code command-line flag whose behavior was changed in version 2.1.286, released September 30, 2026. That release limited a `--bare` session in three ways: it connected only the MCP servers named on the command line, it sent the model no system reminders, and it started no background tasks. Shell timeouts changed as well. A shell command that reached its timeout under `--bare` was stopped, where it had previously been moved to the background.